A newly hired operations lead keeps running into the same puzzles during his first week. He doesn't know who a given colleague reports to, who sits under a particular director, or what details the company records about each person. He wonders whether Claude can reach that kind of information from the company's HR system.

Shapes MCP, the connection that the Shapes plugin in the Claude Marketplace makes between Claude and live HR data, lists tools for this area. The employee and organization tools are `get_employees`, `get_employee`, `get_current_user`, `get_employee_field_types`, `get_employee_field_values`, `get_entities`, `get_profile_picture` and `employee_insights`. Two further tools concern the hierarchy: `get_reporting_chain` and `search_in_hierarchy`. The Shapes listing also says existing Shapes permissions carry through to every conversation, so he would see only what his own access already allows.